Entry points are an MCP App capability in Claude. An MCP App is interactive UI that an MCP server renders in Claude, and entry points let people open it from the **Artifacts** page without asking Claude for the app. People can also pin the app to the sidebar. Three conditions apply: entry points aren't available in every organization, they need a connector backed by a remote server, and for a directory connector they are available only under a Verified listing.